**Design note: where links come from in a Claude agent that uses web fetch**

This agent runs on the Claude Messages API with `web_fetch_20260318`, the tool version it uses to retrieve pages, and a client-side `run_code` tool that executes Python written by Claude.

**Reference links.** The first draft listed documentation URLs in the system prompt. Web fetch cannot retrieve a URL that appears only there, so the application also places those links in a user message. URLs that exist only in Claude's own output are likewise unfetchable, as are those from other server-side tools such as code execution, the MCP connector or tool search.

**The code runner.** Client-side tool results are treated differently: by default they are an accepted origin for URLs, even when they repeat Claude's text. A script that prints an address would make that address fetchable. The `url_sources` parameter, which limits accepted origins, removes the runner:

```json
{
  "type": "web_fetch_20260318",
  "name": "web_fetch",
  "url_sources": {
    "client_tool_results": {
      "type": "except",
      "tools": [{ "type": "tool_reference", "name": "run_code" }]
    }
  }
}
```

The other two keys keep their `{"type": "all"}` default. `user_input` offers just `"all"` or `"none"`. `server_tool_results`, like `client_tool_results`, also takes `"only"` and `"except"` filters, and its filters name `web_search` or `web_fetch`.

**Links with secrets.** Some client tools return URLs containing an API key. Web fetch refuses a URL that appears to hold a credential, such as a key or password, with `url_not_allowed`. The exception is a credential that also appears in the system prompt or in the text of a user message. Appearing in a tool result alone is not enough, so a URL of this kind that must be fetched goes into a user message.